"If I edit the instructions, is the old wording gone?" asked the developer of a language-tutoring app, who had been pasting each prompt into a spreadsheet with a date beside it. For Claude Managed Agents the spreadsheet is unnecessary. An agent, the stored object holding the model, system prompt and tools, is immutable per version. An update that changes it creates a new version instead of rewriting the existing one. In the Ruby SDK:

```ruby
updated_agent = client.beta.agents.update(
  agent.id,
  version: agent.version,
  system_: "You are a Spanish tutor. Correct one mistake at a time."
)
puts "New version: #{updated_agent.version}"
```

The new version appears when the update actually changes the agent. A session can name the version it wants through the hash form `agent: {type: "agent", id: agent.id, version: agent.version}` in `client.beta.sessions.create`, and `client.beta.agents.versions.list(agent.id)` lists all the versions.